A cloud consultant has two small puzzles with Claude Code. She wants teammate mode set up for iTerm2, and she wants a quick way to renew her credentials for Claude Platform on AWS from inside a session.

Claude Code 2.1.186 covered both. It added this setting:

```
teammateMode: "iterm2"
```

It came with a warning that appears when auto mode cannot find the `it2` CLI. If she sees that warning, the missing piece is `it2`.

For credentials, the release added an option to `/login` labeled "Claude Platform on AWS - refresh credentials". The option has a condition: it is there when `awsAuthRefresh` is configured. With `awsAuthRefresh` in place, she runs `/login` and picks that entry.